**Q: Using Claude Code in VS Code. Some links in Claude's replies show up as plain text with the address, and clicking doesn't open my browser. Is link rendering broken?**

Check where those links point. Claude Code 2.1.319 (November 6, 2026) changed how VS Code handles certain links in Claude's replies. Links that point at Claude sign-in, connector or API addresses show as text with the address instead of opening in the browser.

A link of one of those three kinds appearing as text is therefore the intended behavior, and you can read the address directly in the reply. The change was listed for VS Code and named only those three kinds of address.